Before migrating a genealogy app from the Claude API to Google Cloud, an engineer compares model lists to see what would be lost. The app traces family lines by having Claude script hundreds of archive searches and keep only matching records.

That workflow is programmatic tool calling: Claude writes code that calls your tools in a code execution container, through the Messages API with tool version `code_execution_20260120` or later.

The comparison turns up exactly one difference. Claude Mythos Preview is listed for the feature on the Claude API but not on Claude Models on Google Cloud (Anthropic managed) or Microsoft Foundry (hosted on Anthropic). Claude Platform on AWS omits it too. Any route that uses Claude Mythos Preview must stay on the Claude API or switch models. Claude Mythos 5.2, 5.1, and 5 are listed on the Google Cloud and Foundry offerings.